Give a pretrained language model extra training on a new dataset, and it starts to imitate the traits and patterns of that dataset. This effect can be put to use when a model should suit a specific writing style, domain or task. The same effect is a reason for caution, because the chosen data can influence both performance and biases and needs careful thought. The process is named fine-tuning. Claude has already undergone it, though it is not currently something the Claude API provides.